No verdict that a trademark is clear comes out of a first-pass triage, whatever the search turns up. A clearance opinion requires a full professional search and the judgment of registered trademark counsel, and clients have been sued over marks that passed a knockout search. The refusal ever to declare a mark clear is described as the loudest guardrail in the ip-legal plugin, and it governs `/ip-legal:clearance`, the trademark triage skill in Anthropic's claude-for-legal repository.